**Q: One result from my Claude Message Batch shows `usage.output_tokens` higher than the `max_tokens` I set. I've always treated that parameter as a hard cap on a request's total output. Is this a bug?**

Not if the request used server tools. In the `params` of a request sent to the beta `POST /v1/messages/batches` endpoint, `max_tokens` sets the maximum number of tokens to generate, and that limit applies to each call to the requested model. A request that uses server tools can call the model more than once, with the limit applying to every call separately. The request's `usage.output_tokens` can therefore exceed `max_tokens`. For requests with server tools, read `max_tokens` as a per-call limit, not as a cap on the whole request's output.